**Model selection on the Claude Platform: three criteria**

Model selection is an evaluation of capability, speed, and cost across the Claude model family. The newest models that Anthropic measured for its cost and intelligence guide run, from lowest to highest cost and capability, Claude Haiku 5.5, Claude Sonnet 5.5, Claude Opus 5.5, and Claude Fable 5.2, the frontier model. A model newer than these can raise or lower cost per task, so an upgrade should be tested before switching. The documentation page "Choosing the right model" covers the evaluation.